A technical lead is comparing ways to give her research assistant access to the internet. Thoroughness matters most to her, so she looks for a team that has tested several options.

One such report comes from Adaptive (Adaptive.ai), an AI tool for consumers to create end-to-end apps. In Anthropic's May 7, 2025 announcement of web search on the Anthropic API, Adaptive co-founder Dennis Xu said: "Anthropic's web search delivers consistently thorough results that have outperformed other tools we've tested. The depth and accuracy of Claude's responses and its ability to function as a research agent will make a significant difference in how effectively we enable our customers to build web-enabled products."

The comparison is Xu's claim about Adaptive's own testing. To try the tool herself, she enables web search in her Messages API requests.